A support-ticket triage agent, written with Anthropic's TypeScript SDK, fails a single request with a `401` shortly after the back end renews the customer's token. The following request works.

This is expected with Linked billing, part of the Claude Platform OAuth beta, when a sandbox gets a customer's OAuth access token from a credentials file. Within a few minutes of a refresh, a request carrying the earlier token gets a `401`. A client can then read the credentials file again and resend the request with the new token. The TypeScript and C# SDKs, used on their own, behave differently: that one request fails.

The developer handles it by sending the failed request once more, because the next request uses the new token. A C# version of the agent needs the same single resend.